# Decision guide: which Claude Cowork feature makes headcount reconciliation repeatable?

Headcount reconciliation compares the HRIS (human resources information system), the budget, and the general ledger (GL). Claude Cowork offers several ways to carry the work from one close to the next.

| If you need... | Use... |
|---|---|
| HRIS and GL codes lined up | A reference file in the working folder |
| Standing context each month | A project |
| Your standards applied to the task | A skill |
| Runs without a manual start | A scheduled task |
| One method across teams | A shared skill |

**Reference file.** Where the two systems code cost centers differently, place a crosswalk such as `cost-center-map.csv` in the folder Claude works from.

**Project.** Creating one from the headcount folder keeps the cost-center map and the FTE-vs-contractor rules (FTE means full-time equivalent) attached every month.

**Skill.** Explain your rules first, including break categories (the types of difference you track) and loaded-cost assumptions. Then prompt: "Make what we've done in this task so far into a skill called /headcount-recon." Review the result, and save it yourself if Claude hasn't.

**Scheduled task.** Ask Claude to set one up, or open Scheduled in the sidebar, and `/headcount-recon` runs against the newest roster and payroll automatically. A task that uses a folder on your computer needs that computer on and awake, with the Claude desktop app open.

**Shared skill.** Because `/headcount-recon` carries the map, categories, and cost assumptions, sharing it lets HR, FP&A (financial planning and analysis), and Accounting reconcile from a single definition of a head.